**My reading of the environment-aware checks example is that staging can have warnings and still be fine, while production is stricter. Do I have that correct?**

You do. The `run-checks.md` example command in the plugin-dev command-development skill for Claude Code sets separate pass criteria for each of three environments:

```markdown
Analyze results based on environment requirements:

**Production:** All checks must pass with zero critical issues
**Staging:** No critical issues, warnings acceptable
**Development:** Focus on blocking issues only

Report status and recommend proceed/block decision.
```

Production is the strictest, because every check has to pass and critical issues must number zero. Staging also rules out critical issues but accepts warnings. Development narrows attention to blocking issues only. The command's last line asks Claude to report the status and recommend a decision to proceed or block.